A value above 1.0 is the sign that Claude is calling several tools in a single response. To obtain the number, collect the messages that the Claude API returned over a run, keep only those that include a `tool_use` block, count all the `tool_use` blocks in them, and divide by how many messages were kept. Ten calls spread over four such messages give 2.5. This figure is the average number of tools per message.